**Q: Network engineer here. Our services only accept traffic we've explicitly approved. Is there anything we need to open up before Claude Tag can use them?**

Yes, check Claude Tag's network requirements, which specify what your organization's services must allowlist (explicitly permit) so that Claude can reach them. The **Network requirements** page holds those details. Claude Tag is Claude working in your team's Slack channels, available on Team and Enterprise plans.

That allowlisting happens on your services' side. Giving Claude the tool is a separate step in Claude Tag's admin settings at `claude.ai/admin-settings/claude-tag`: click **Add** on the **Claude's connectors** tab to connect a tool, or use **Add > Domain** under **What's in it** on a bundle's page for an API that has no credential. A bundle is a named set of connectors, repositories, domains, plugins, and instructions.